An inline JWKS (JSON Web Key Set) on an Anthropic federation issuer needs an update every time SPIRE rotates its JWT signing keys. By default that rotation follows the CA's schedule, `ca_ttl`, which is 24 hours. Each update has two parts. The new key goes in before workloads begin presenting it for Claude API access, and a superseded key comes out once the tokens signed with it have expired. Removal matters because a stale key left in the inline set stays trusted indefinitely.